**`403 Forbidden` responses that a Claude connector's app didn't send**

`403 Forbidden` entries in infrastructure logs are a useful clue when Claude can't connect to an MCP (Model Context Protocol) server. If the application didn't generate those responses, a layer in front of it probably did: the CDN (content delivery network) or WAF (web application firewall) is likely blocking Anthropic's traffic. Claude reaches the server from Anthropic's infrastructure, so a block on that traffic breaks the connection.